**Q: My instinct is that a skill file for a code review agent should list every rule as precisely as possible. Does Warp's experience back that up?**

A: The Warp team advises the opposite for self-improving skills, the files that encode an agent's knowledge: write principles, not rules. Warp founder Zach Lloyd says to construct the skill "as though you're instructing a smart person, not like you're programming a computer." His example is that a direction like "Look for repeated code" guides the agent better than exhaustive variable naming rules. The team pairs this with a second tip, which is to explain the why. Giving the rationale behind a rule lets the agent reason about the problem instead of following rigid instructions, and that allows it to generalize better.